Devon, a data engineer, has just moved to a new workstation. When he asks Claude Code to find the definition of a function in one of his Python files, the lookup comes back as an error. He asks for the references instead and gets an error again.

Both requests went through the LSP tool, which gives Claude code intelligence from a running language server. When Claude Code can't start the language server for a file, it returns an error result for each LSP call on that file. Asking again in different words produces another error for as long as the server can't start.

One thing for Devon to check is the server binary. The code intelligence plugin for a language provides Claude Code with the server's configuration, while installing the binary is left to the user.